Library staff discover that the hourly agent tidying their catalog is merging records it should leave alone. The developer needs an ordered shutdown checklist.

For Claude Managed Agents (beta), the sequence is:

1. Send the `user.interrupt` event by itself.
2. Because the agent is scheduled, pause its deployment so no new scheduled run begins. Archive the deployment instead to end the schedule permanently.
3. Rotate any key that might be exposed, at the service that issued it.
4. If workflow runs are open, send a `user.message` asking the agent to stop them, since an interrupt ends no run.
5. Wait until the session is `idle`. A running session cannot be archived or deleted.
6. Archive the session to retain its history, and delete it once the history is no longer needed.

The interrupt does not reverse the merges that were already made.